**Anatomy of an assistant turn written by two Claude models**

Client-side refusal fallback, a beta middleware in the Claude SDKs for Python, TypeScript, C#, Go, Java, PHP, and Ruby, can produce a turn that one model begins and another finishes. Such a turn has two lives: first as a stream, then as history.

*As a stream.* The requested model emits some output and stops with `stop_reason: "refusal"`. If the middleware retries, it appends the fallback model's events to the stream that is already open. The caller sees `message_start` once. A `fallback` block marks each handover, and `usage.iterations` arrives in the closing `message_delta`.

The fallback model doesn't necessarily start over. Where the refusal permits it, that model carries on from the partial output. The API can reject this form of request, and the middleware then sends the retry once without the continuation.

*As history.* On the next request, the last `fallback` block in the turn acts as a dividing line. The C#, Go, and Java SDKs clean up the most, removing four kinds of block that come before that line:

- thinking blocks
- `connector_text`
- all `tool_use` blocks
- any `server_tool_use` that has no result

Python, TypeScript, and Ruby leave those blocks for the application to omit. PHP removes only unanswered `tool_use` blocks, and only on streaming requests.

*The neighboring turns.* This cleanup is limited to turns that contain a `fallback` block. Thinking blocks in all other turns travel through the middleware unmodified. The API then decides what survives, dropping any thinking block that the fallback model can't read.